Checking a cURL command meant to fetch Claude Enterprise engagement data comes down to three questions. Is the Analytics API key from claude.ai passed in `x-api-key`? Is the `anthropic-version` header included? Does the URL fall under `https://api.anthropic.com/v1/organizations/analytics/`? That last value is the base path where the endpoints of the Claude Enterprise Analytics API are found.